Weeks of reviews have gone unanswered at a small driving school, and the instructor who runs it worries about software posting in his name. In Anthropic's small-business plugin, the review-reputation skill's example report shows how replies are handled for the sample business Okonkwo Mechanical. It lists three unanswered Google reviews, oldest first: three stars on Jun 18, one star on Jul 12 and five stars on Jul 20. The happy customer gets a draft too, in the voice of the owner, Ray:

```
★★★★★  Google · Jul 20 · L. Okafor
"Marcus went into a crawlspace I wouldn't send anyone into. Runs perfect."

Draft reply:
  Thanks — I'll pass that to Marcus. He mentioned that crawlspace. Give us
  a shout when it's time for the fall check. — Ray

Post this, edit it, or skip it?
```

Every draft ends with that same prompt, and Ray approves all three replies one at a time.